**Some entries in our Claude Code managed settings start with `//`. Can I copy them unchanged into the Enterprise Admin Console?**

Some of them, but not all. If an entry under `sandbox` or in `disabledMcpjsonServers` starts with `//`, remove one slash when you move it into the console, because Claude Code ignores such an entry. For example, a `sandbox.filesystem.denyRead` entry written as `//data/builds` becomes `/data/builds`. Deny and ask rules are the opposite case: leave the `//` in them exactly as it is. A blanket find-and-replace across the file would wrongly change those rules, so edit only the `sandbox` and `disabledMcpjsonServers` entries.